**Which provider covers which research task**

Creating scientific illustrations maps to BioRender, whose category placeholder is `~~scientific illustration`. Managing research data collaboratively maps to Sage Bionetworks (`~~data repository`), and managing lab data maps to the Benchling platform (`~~lab platform`). Histopathology and drug discovery with AI for biology map to Owkin (`~~AI research`). Each of these providers appears as an MCP server integration in the Bio-Research plugin, which Anthropic publishes for life science researchers.